`files that weren't checked against a repository` is a message from `claude rm`, the Claude Code command that deletes a background session. It says that files are still present in the session's worktree directory, and that this directory falls into one of two cases: it isn't inside any git repository, or a `WorktreeCreate` hook manages it. Such a hook lets Claude isolate edits under a version control system other than git. Copy out any files you want to keep before you clear the directory.